File contents and directory listings reach Claude in a `tool_result` content block, placed inside a new `user` message that continues the Messages API conversation. The application produces them after taking the path from Claude's `tool_use` block, such as this request for a directory:

```json
{
  "type": "tool_use",
  "id": "toolu_02B19r91rw91mr917835mr9",
  "name": "str_replace_based_edit_tool",
  "input": {
    "command": "view",
    "path": "src/"
  }
}
```

Taking the path, reading or listing it, and replying this way is how an application handles the text editor tool's `view` command.